**How to port an async tools loop to Go or Java**

On the Claude Messages API, async tools let an application reply at once to a slow tool call with a `tool_result` whose `status` is `"running"`, then deliver the real outcome in a later `tool_result` for that call. A loop for `claude-opus-5-6` written in Go or Java needs three SDK-specific pieces.

**Step 1: raise the retry count.** A loop that stops on a brief API overload abandons calls that are still running, so build the client with 10 retries.

- Go: `anthropic.NewClient(option.WithMaxRetries(10))`
- Java: `AnthropicOkHttpClient.builder().fromEnv().maxRetries(10).build()`

**Step 2: put the wait tool in `tools`.** The model calls this tool when it has nothing to do until a result arrives, and your code answers the call. Both entries below set the longest single wait to 600 seconds.

```go
{OfWaitTool20261101: &anthropic.WaitTool20261101Param{MaxWaitSeconds: anthropic.Int(600)}}
```

```java
ToolUnion.ofWaitTool20261101(WaitTool20261101.builder().maxWaitSeconds(600L).build())
```

Go wraps the number in `anthropic.Int`, and Java passes a long, `600L`.

**Step 3: mark the first result as running.** In Go, set `Status: anthropic.ToolResultBlockParamStatusRunning` on an `anthropic.ToolResultBlockParam`. In Java, chain `.status(ToolResultBlockParam.Status.RUNNING)` onto `ToolResultBlockParam.builder()`.

Two checks finish the port. First, search the result-building code for `is_error`: one `tool_result` block cannot carry both that field and `status`. Where an SDK helper fills in `is_error` on your behalf, skip the helper and construct the block directly. Second, leave the request on the regular Messages call. Async tools require no beta header and no `client.beta.messages.create`; those come in only when the request also uses a beta feature such as server-side `fallbacks`, and the header is then that feature's own.